Background mode for computer use is a beta feature that Anthropic announced on September 2, 2026. Computer use is Claude's ability to operate apps by clicking and typing, and Background mode lets Claude do this with apps on a Mac in the background. At the announcement, the beta covered Pro and Max plans and worked in two products, Claude Cowork and Claude Code.